How many entries does the secrets store need? A developer at a landscaping-quotes startup is asking this before connecting Claude to the pricing MCP (Model Context Protocol) server on the company's private network.

MCP tunnels on Claude Platform (research preview, access by request) need two credentials at runtime, one for each container in the tunnel stack:

- The tunnel token authenticates the outbound connection made by cloudflared, the tunnel connector.
- A server certificate, signed by a CA (certificate authority) registered on the tunnel, is presented by the proxy, Anthropic's routing component. It does so during the inner TLS handshake with Anthropic's back end.

There are two ways to supply them. With programmatic access, a setup component fetches the token, generates the CA and certificate, and registers the CA. In manual mode, the developer does those steps and passes the token and certificate to the stack as secrets.